Home screen widgets that Claude makes in Claude for Android (beta, on the Pro, Max, and Ultra plans) save counts, lists, and other entries only on the device where you entered them. This data doesn't sync to your other devices and isn't included in your backups. You lose it when you move to a new phone, and also when you delete the widget or the artifact behind it. A water tracker's running count, for example, won't follow you to a replacement phone.